**Message threads over plain HTTP: a porting guide**

A team calling `POST /v1/messages` with cURL wants smaller requests in a long chat. Message threads (beta) let the Claude Messages API hold the conversation briefly, and they need no SDK helper. Add this header to every request of the thread:

```
anthropic-beta: message-threads-2026-08-12
```

With an SDK's ordinary `create`, the same value belongs in `betas`. Every request also carries a `thread` object. The opening body creates the thread:

```json
{
  "model": "claude-opus-5-6",
  "max_tokens": 16000,
  "cache_control": {"type": "ephemeral"},
  "system": "You are a support agent for Acme. Keep replies short.",
  "messages": [{"role": "user", "content": "Hi! I have a question about an order."}],
  "thread": {"type": "create"}
}
```

The following body continues it:

```json
{
  "model": "claude-opus-5-6",
  "max_tokens": 16000,
  "cache_control": {"type": "ephemeral"},
  "messages": [{"role": "user", "content": "How long does standard shipping take?"}],
  "thread": {"type": "continue", "previous_message_id": "<previous response id>"}
}
```

The model, token limit and `cache_control` repeat unchanged. Three things move: `thread` switches type and names the previous response, `system` disappears (as does `tools`, if the create request had any), and `messages` shrinks from stored history plus new messages to the new messages alone. Including `system` or `tools` in a continue request, even as `null`, returns a 400.

Storing the conversation remains the client's duty, because a thread is best-effort and the client must replay it when a continue fails. No third body shape exists for that. A replay is the first body again, with the full stored conversation in `messages`. To know later which kind of create just succeeded, note whether a previous response id existed at the time; in Python that is `replayed = previous_id is not None`. Set the flag to false once a continue request succeeds.